**Lab notebook: preparing a spreadsheet-formula helper on the Claude API**

*Monday.* The helper will use thinking, the reasoning that Claude does before answering. Before building any screen, I need to know what that reasoning looks like and how many tokens it uses. Anthropic's cookbook recipe "Work with thinking blocks" matches this need. Its topics are adaptive thinking, how to read Claude's reasoning, how to stream it, and how to count the tokens that it takes.

*Tuesday.* The next open question is effort, a setting that comes in several levels. Anthropic's example "Comparing effort levels" gives the method: send one prompt at every effort level, then compare tokens and time. I will use one hard formula question, with the wording identical in each run, and record a row per level with the token count and the elapsed time. Tokens speak to cost and time speaks to speed.

*Wednesday.* Screen design. My draft mockup labeled the upper area "Claude's thinking". In Anthropic's example "Streaming thinking summaries", what the user sees arriving is a summary of Claude's thinking, so I renamed the area "Thinking summary".

*Thursday.* The mockup also had the answer appearing first, with the reasoning available below it afterward. The streaming example works the other way around: the summary is shown while it comes in, and the answer follows. I changed the layout to match that sequence.